A question about a Model Context Protocol server listed on a subregistry, for example the GitHub MCP Registry, goes straight to that subregistry. Subregistries sit downstream of the official registry and may moderate under their own policies. The rules that apply to entries at `registry.modelcontextprotocol.io` are a separate matter: that address is the official MCP Registry (in preview), and it is the whole scope of the MCP Registry Moderation Policy.